**My manager wants a timeline of when each customer was restricted and when it lifted. Will Claude Platform push those events to us?**

It won't. Anthropic sends no webhook events when an enforcement action (a restriction or ban on a user profile) opens or ends, so you build the timeline yourself. Run a job that lists your user profiles at regular intervals. On each run, compare every profile's `enforcement_status` and `enforcement_actions` against the values from the previous run; a difference tells you that an action opened or ended in between. Save the actions as you read them, because `enforcement_actions` holds only open actions. Once an action ends, it disappears from that list, and your stored copy is what gives you a history.